**Is agent memory generally available on any Claude model yet, or is it still a preview?**

It is still in beta, and that holds for every model. Memory stores are the Claude Managed Agents feature that lets an agent carry information such as user preferences, project conventions and prior mistakes from one session to the next. Without one, each session starts with a fresh context by default.

Choosing a different model doesn't change the status. Whether your agent runs on `claude-opus-5-6`, `claude-sonnet-5-6` or `claude-haiku-4-5-20251001`, memory stores are a beta feature. In the Python SDK, the calls sit under the `beta` namespace, as in this listing of stores:

```python
for memory_store in client.beta.memory_stores.list(include_archived=True):
    print(memory_store.id, memory_store.name, memory_store.archived_at)
```